Five parts make up the interview guide layout recommended to small businesses by Anthropic's small-business plugin. Such a document opens with a Role Summary, continues with an Interview Stage Map and a Competency Question Bank, then sets out a Scoring Rubric and closes with a Debrief Guide. This outline is described in `interview-guide-structure.md`, a reference file of the plugin's job-post-builder skill in the anthropics/knowledge-work-plugins GitHub repository.